**`thinking: {"type": "between_tools"}` in a fallback retry**

`between_tools` is a thinking type that only Claude Sonnet 5.5 accepts.

```json
"thinking": {"type": "between_tools"}
```

Your own retry of a refused request on a fallback model has to omit `thinking` or set a type that the fallback model accepts. If the retry sends a credit token to redeem fallback credit, only omission keeps the token valid, and only when the refused request sent the `server-side-fallback-2026-07-01` beta. Switching to another type loses the token.